# Questions and answers: AWS permissions and checks for Zoom BYOS

Bring Your Own Storage (BYOS) lets the Zoom Video SDK upload cloud recordings into a customer's Amazon S3 bucket. These answers, based on the BYOS guide in the Zoom plugin for Claude, concern Cross Account Access, the authentication method that uses an IAM role.

**Which S3 actions does the role's policy allow?**
Five in total. Two apply to the bucket resource `arn:aws:s3:::your_bucket_name`: `s3:ListBucket` and `s3:GetBucketLocation`. Three apply to the objects, addressed as `arn:aws:s3:::your_bucket_name/*`: `s3:GetObject`, `s3:PutObject` and `s3:DeleteObject`.

**Who is allowed to assume the role?**
The trust relationship names Zoom's ARN as the AWS principal and permits it the action `sts:AssumeRole`. That permission carries a condition:

```json
"Condition": {
  "StringEquals": {
    "sts:ExternalId": "YOUR_ZOOM_ACCOUNT_ID"
  }
}
```

The value of `sts:ExternalId` must equal the customer's own Zoom account ID.

**How does Zoom check that the credentials work?**
It performs HTTP PUT, GET and LIST operations against the bucket.

**How is the finished setup tested?**
By recording a Video SDK session and looking for the recordings in the S3 bucket.

**Where in the bucket should one look?**
Under a path organized by year, month, day and a GUID:

```
Buckets/{bucketName}/cmr/byos/{YYYY}/{MM}/{DD}/{GUID}/cmr_byos/
```